Which files get reviewed in an AI policy sweep depends on one recorded date. Files dated after `Last policy sweep` are in scope; a missing date means a first sweep covering all outputs. If nothing new has appeared, the message reads: "No new outputs since [last sweep date]. AI policy appears current with recent practice. Next scheduled sweep: [date]." These scoping rules come from policy-monitor, a skill in the ai-governance-legal plugin of Anthropic's claude-for-legal repository.